**How do I detect async tool support per model in code? Also, my SDK has no types for it.**

On the Claude API, look the model up in the Models API and read its `capabilities.async_tools.supported` value. Async tools are the Messages API feature that lets your application answer a slow tool call immediately with a `tool_result` block whose `status` is `"running"`, then deliver the result later. Checking the capability at run time saves you from hardcoding a list of models.

For the missing types, update to the latest version of the SDK. Async tools launched on December 9, 2026, and the latest SDK version is how you get their types.